Three days into hand-writing code that assembles Merkle paths, a developer at a pet-sitting marketplace wonders whether a shortcut exists. The goal is modest: show that one Anthropic access event is in the signed record, and that the record has only grown since yesterday.

Two Compliance API endpoints of the Access Transparency transparency log (beta), under `/v1/compliance/transparency_log/`, deliver those proofs. `GET /inclusion` returns an inclusion proof for a single event, showing that it sits at its position under a checkpoint, the signed statement committing to all entries. `GET /consistency` returns a consistency proof running from a checkpoint the developer already holds to the latest one.

Using the shortcut does not mean taking the server's word. The client verifies the returned hashes against a signed checkpoint. Both endpoints are conveniences, and computing the identical proofs from Merkle hash tiles remains an option.